Teams Chat is one of the services that Claude's Microsoft 365 connector covers for work or school accounts. Claude can read discussions in channels and in chats. Sending chat and channel messages is possible only when write actions, the connector's ability to make changes, are on for the organization. In either case, Teams settings and permissions are beyond Claude's reach, since it can't change them.